`doc:` and `description` do the same job in two languages: each gives a field a description in a schema for structured outputs, Claude's schema-conforming responses. `doc:` is a keyword on a field declaration in the Claude Ruby SDK. `description` is an argument of the `#[Constrained]` attribute in the Claude PHP SDK, and it is sent in the schema.

```ruby
optional :reason, String, doc: "why is this number mathematically significant?"
```

```php
#[Constrained(description: 'Age in years')]
public int $age;
```